**The two Unlink controls in the Claude Console**

**Unlink** appears in two places in the Claude Console for Linked billing, part of Claude Platform OAuth (beta), and the two differ in reach. On an app's **Overview** tab, under **Linked customers**, **Unlink** in a customer's row menu ends that customer's connection to that app only. On the User profiles page, **Unlink** sits in a profile's row menu and at the top right of the profile's page. That one ends the profile's connections to all of your apps, test apps included.